CLAUDE.md files are context files that Claude Code reads automatically when any session starts. A root file carries the big picture, while files in subdirectories record local conventions. Anthropic's May 14, 2026 article on large codebases describes them as supplying the codebase knowledge Claude needs to do anything well. Because they load every session whatever the task, Anthropic advises limiting them to what applies broadly, so they don't become a drag on performance.